Claude Sonnet 3.7 had a version of the text editor tool optimized for it. That version added no capabilities and removed none: it could do exactly what the earlier `text_editor_20241022` did for viewing, creating and editing files. Its identifier is `text_editor_20250124`. The date in that identifier differs from the date of its change log entry, March 13, 2025, which marks the introduction of standalone documentation for the text editor tool.